**I run long builds in Claude Code background sessions on Windows. If Claude Code updates or restarts midway, do I lose the work?**

Claude Code 2.1.196 (June 29, 2026) improved this. Long-running commands and workflows in background sessions began surviving the session's process being stopped, restarted or updated. Windows was included: background shells there are handed off instead of being killed.

The same release covered a second failure case. Background agent workers killed by a daemon restart began resuming automatically from where they left off. That resume happens the next time the agents view opens, so open the view after a daemon restart to get those workers going again. Run `claude --version` to confirm that you have 2.1.196 or later.